**Half the width, half the height, all session long**

Halving both sides of a 2560x1440 display gives 1280x720, an image with the same aspect ratio as the screen. That is the kind of size to choose for the full screenshots a desktop agent sends to Claude: proportional to the display, picked once, and left unchanged until the session ends. In a TypeScript subclass of the beta `BetaAbstractComputerToolset20260801` class (the advice is identical for Python), you can record the choice in a constant of your own named `SCREENSHOT_SIZE`.

```typescript
const SCREENSHOT_SIZE = { width: 1280, height: 720 }; // the size of every full screenshot
const DISPLAY_SIZE = { width: 2560, height: 1440 };
```